Retrieving one text message from a Zoom Phone account takes both a session ID and a message ID: the call is `GET /phone/sms/sessions/{sessionId}/messages/{messageId}`, operation `smsByMessageId`. Syncing SMS by session ID is `GET /phone/sms/sessions/{sessionId}/sync` (`smsSessionSync`), and session details come from `GET /phone/sms/sessions/{sessionId}` (`smsSessionDetails`). For the account's SMS sessions as a whole, the Zoom Phone API offers `GET /phone/sms/sessions`, whose operation ID in the Zoom plugin's reference is `accountSmsSession`.